**Exit code `14` of the MCP Inspector CLI**

Exit code `14`, named `server_exited` in the JSON error envelope, means that a stdio server never came up. A stdio server is one that the MCP Inspector CLI spawns from a positional command, such as `node build/index.js`. Either that command couldn't be spawned, or the process exited before answering. The server's own stderr is printed above the envelope and is the diagnosis.